**Q: Tool names for gates, experiments and dynamic configs in the Statsig connector for Claude?**

Each of those three resource types has a create, a read and an update tool in the Statsig connector for Claude, nine tools in all:

- Gates: `gate_create`, `gate_read`, `gate_update`
- Experiments: `experiment_create`, `experiment_read`, `experiment_update`
- Dynamic configs: `dynamic_config_create`, `dynamic_config_read`, `dynamic_config_update`

Creating resources and changing configuration require write access, and updates require confirmation. Which of these tools you actually get depends on the access you authorized in Statsig and on your project's configuration.